Linking Claude to an outside system, such as an inventory API or a weather service, works by giving Claude functions that it can invoke during a request. Some of these functions are defined by the application's own developers, and others are provided ready-made by Anthropic. Claude Platform names this capability tool use. Developers who search for "function calling" are looking for the same thing, since the two terms are synonyms on the platform.